**`Read` tool in the TypeScript Agent SDK**

`Read` reads files from the local filesystem. It handles text, images, PDFs and Jupyter notebooks. The input type, `FileReadInput`, requires only `file_path`. Four fields are optional: the numbers `offset` and `limit`, the string `pages`, and the boolean `allow_large`. Use `pages` for a PDF page range such as `"1-5"`. The `allow_large` field needs Agent SDK v0.3.296 or later.

```typescript
type FileReadInput = {
  file_path: string;
  offset?: number;
  limit?: number;
  pages?: string;
  allow_large?: boolean;
};
```